**Q: My understanding is that `demand-draft` in the litigation-legal plugin judges materiality against our own house configuration. Correct?**

A: Correct. Once a demand letter has been drafted, the `demand-draft` command of the Litigation Counsel plugin (`litigation-legal`, in Anthropic's claude-for-legal repository) assesses how material the demand is. The heuristic it uses comes from the house file at this path:

```
~/.claude/plugins/config/claude-for-legal/litigation-legal/CLAUDE.md
```

The command then offers to create a matter, meaning an entry tracked in the portfolio. Accepting adds a row to `matters/_log.yaml`, while immaterial demands remain only in the `demand-letters/` folder.